**Small glossary of PHP keys for Claude thinking and caching**

The Anthropic PHP SDK describes requests with plain arrays. This array-shape syntax, with camelCase keys, is the idiomatic style, so multi-word names appear as `cacheControl` and `budgetTokens`. The entries below cover the names that a PHP developer meets when using extended thinking and prompt caching.

**`cacheControl`.** The marker that sets up prompt caching on a block. Its value is `['type' => 'ephemeral']`. When `system:` holds an array of text blocks, the key goes on the last of them.

**`ttl`.** Time to live, an optional key inside the cache marker. Writing `'cacheControl' => ['type' => 'ephemeral', 'ttl' => '1h']` gives the cache a lifetime of one hour.

**`budgetTokens`.** The thinking budget inside `thinking:`, written `['type' => 'enabled', 'budgetTokens' => N]`. It is meant for older models. Opus 4.6 and Sonnet 4.6 deprecate it, and Opus 4.7+, Sonnet 5+ and Fable / Mythos 5/5.1/5.2 return a 400 for it.

**`display`.** A key inside `thinking:` that decides whether thinking text comes back. Its default is omitted on Fable 5/5.1/5.2, Mythos 5/5.1/5.2, Opus 4.7+ and Sonnet 5+, which leaves `$block->thinking` empty. A request opts in to a summary with `['type' => 'adaptive', 'display' => 'summarized']`.

**`ThinkingBlock`.** The class `Anthropic\Messages\ThinkingBlock`, one of the block types in `$message->content`. Its `thinking` property holds the reasoning text.

**`signature`.** A property of each `ThinkingBlock`, read as `$block->signature`. The string is opaque. An application that passes thinking blocks back in a multi-turn conversation must preserve it verbatim, with no trimming or rewriting.